**`break` inside a tool runner loop**

`break` ends iteration over the beta SDK tool runner, and your code may use it on any pass. It is one of three exits. The other two belong to the runner itself: it finishes when a message from Claude includes no tool use, and it finishes on reaching `max_iterations`, which applies only when you have set that option. This Java loop leaves after its first message:

```java
for (BetaMessage message : runner) {
    IO.println(message);
    break;
}
```